# Workshop notes: from open brief to locked palette with Claude Sonnet 5

These notes describe a three-stage flow for a session on frontend generation.

**Stage one: notice the default.** Participants begin with a loose request, such as an internal console for an enterprise app. On briefs this open, Claude Sonnet 5 might settle into the same visual style each time. Some briefs look good in it. Enterprise apps, dashboards, dev tools, fintech and healthcare products are the cases where it can be a poor match.

**Stage two: ask for directions.** Raising `temperature` for variety is not possible, because Claude Sonnet 5 does not accept that parameter. The recommended substitute is to have the model lay out choices and wait:

```text
Before building, propose 4 distinct visual directions tailored to this brief (each as: bg hex / accent hex / typeface, plus a one-line rationale). Ask the user to pick one, then implement only that direction.
```

The default is broken at this point, and the participant controls which direction gets built.

**Stage three: study a full specification.** When a look is already decided, it can be written out in detail. The sample discussed is a desktop landing page. Its mood is cold and monochrome, and bright accents are excluded. Content sits in a centered max-width container, divided into clear horizontal sections with generous margins. The typeface is a square, angular sans-serif set with wider letter spacing, and the buttons are flat with only subtle hover changes. The brief closes by fixing the colors:

```text
Color palette should stay within this range:
#E9ECEC, #C9D2D4, #8C9A9E, #44545B, #11171B.
```